**The `x-amz-security-token` header in Update Deployment on AWS**

`x-amz-security-token` is the header that carries the AWS session token in the Claude Platform on AWS example for the beta Managed Agents Update Deployment endpoint (`POST /v1/deployments/{deployment_id}`). It accompanies SigV4 request signing, which uses the access key ID and the secret access key, so the example supplies three AWS credential values in total:

```bash
--aws-sigv4 "aws:amz:$AWS_REGION:aws-external-anthropic" \
--user "$AWS_ACCESS_KEY_ID:$AWS_SECRET_ACCESS_KEY" \
-H "x-amz-security-token: $AWS_SESSION_TOKEN"
```